# Worked example: following one Safety Case from open to closed

This example traces a Safety Case, a case that Anthropic sends an organization to investigate and answer, through the Safety Cases API. The API is in beta and belongs to the Compliance API.

**November 23.** Safety Case `rvc_01Hq3Zt8KpWv5NcR2yLbXs7D` opens with `created_at` of `2026-11-23T18:42:07.106255Z`. The response window is 7 calendar days from that time.

**November 27.** A Safety Notice arrives. This is a message from Anthropic about one or more Safety Cases or the whole organization, and it can set a deadline. The `message` text field is omitted from this excerpt:

```json
{
  "type": "compliance_review_notice",
  "id": "rvn_01Jt5Yw2MnQx8VbK4zRcHd6F",
  "organization_id": "abcdef01-2345-6789-abcd-ef0123456789",
  "case_ids": ["rvc_01Hq3Zt8KpWv5NcR2yLbXs7D"],
  "kind": { "type": "response_requested" },
  "created_at": "2026-11-27T18:00:00Z",
  "respond_by": "2026-11-30T18:42:07Z"
}
```

Because the kind is `response_requested`, the team answers by responding to the Safety Case. A `question` would go to the Anthropic account team instead, and the third kind is `warning`. Here `respond_by` holds a time, whereas a notice without a deadline has `null`.

**Re-reading the case.** The team takes the ID from `case_ids`:

```
GET /v1/compliance/review/cases/rvc_01Hq3Zt8KpWv5NcR2yLbXs7D
```

The API's `updated_at` has changed, since a Safety Notice now names this Safety Case. Suppose Anthropic also wrote a Safety Case file to the organization's cloud bucket. That file's `updated_at` changes only when Anthropic writes the file. Its times are whole seconds rather than fractional, and its `created_at` can be slightly earlier.

**The ending.** When `status.type` becomes `closed`, `status.reason.type` records one of these outcomes. `responded` shows that Anthropic has the team's response. `window_ended` shows that no valid response came within the 7 calendar days. `ended_by_anthropic` shows that Anthropic ended the Safety Case sooner.